MCP Tools are executable functions that allow language models to perform actions or retrieve information. A Model Context Protocol (MCP) server provides them, and they are one of the three server primitives in specification version 2026-07-28. The remaining two primitives are Prompts, which are pre-defined templates or instructions, and Resources, which are structured data or content.